An agency maintains a PHP storefront and a Ruby booking app. Both need Claude to draw on prompt templates and documents from the agency's own Model Context Protocol (MCP) server, and the lead developer wants to avoid writing the same format conversion twice.

Anthropic's SDKs for both languages offer client-side MCP helpers, which convert between MCP types and Claude API types when the app manages its own MCP connection. Each set of helpers relies on the official MCP library for its language.

For PHP, the helpers use the official MCP PHP SDK, `mcp/sdk`:

```bash
composer require "anthropic-ai/sdk" "guzzlehttp/guzzle:^7" "mcp/sdk"
```

For Ruby, they use the official `mcp` gem:

```bash
bundle add anthropic mcp
```

The storefront can then call `BetaMcp::message($message)` on MCP prompt messages, and the booking app can call `Anthropic::Mcp.message(message)` for the same conversion.